**Which direction each request travels when a connector uses Claude sign-in**

Traffic runs both ways when someone signs in with Claude from a connector, a beta feature. First Claude contacts the developer's authorization server, seeking access to the account that the person holds with the developer; this is called Claude's request. While it is still open, the developer turns to `auth.claude.com` to learn the person's identity, which the person okays on Claude's approval page; this nested second step is the developer's sign-in request.